The usage endpoint of the legacy Usage and Cost API, `/v1/organizations/usage_report/messages`, is authenticated differently on Claude Models on Google Cloud (Anthropic managed). Requests go through the organization-level base URL and use Google Cloud credentials in place of an Admin API key. Among the predefined IAM roles, `roles/claude.admin` is the only one that allows the call.